The 5-minute lifetime of a Claude prompt cache entry is counted from the start of a request. That determines how keep-alive requests, replays of the last call with `max_tokens: 0` that refresh the entry, are scheduled. The first one is due within 4 minutes of the moment the previous request started. After that, another goes out every 4 minutes. The series stops once the next real turn arrives or the session ends.